Sofia, a technical writer, keeps a text file of long prompts. Before every release she opens it, copies her changelog prompt and pastes it into Claude Code.

A skill replaces that routine. In Claude Code, a skill is a reusable prompt or capability stored at `skills/<name>/SKILL.md`. It is invoked with `/name`, or automatically when Claude matches the task to it. Sofia saves her prompt as `.claude/skills/changelog/SKILL.md`, commits it, and types `/changelog` when a release comes up. To have it in all her projects on the machine, she would use global scope and place it under `~/.claude/skills/`.

Her repository also has a `.claude/commands/` folder. Files in `commands/*.md` are single-file prompts that use the same mechanism as skills, and they also exist at project and global scope.